**From survey results to analysis and charts**

A developer holding a file of survey responses may want trends analyzed and visualized, not the rows read back as prose. Including the data as message text gives Claude something to read. For analysis, the file should instead be uploaded with the Claude Files API for use by the code execution tool. The Messages API content block that makes this handoff is `container_upload`. Message `content` for such a request:

```json
[
  { "type": "text", "text": "Analyze these survey responses and chart the trends." },
  { "type": "container_upload", "file_id": "file_011CNha8iCJcU1wXNR6q4V8w" }
]
```